Translating visual settings into an API call by hand is unnecessary when an agent is set up for Claude Managed Agents (beta) in the visual interface. A developer can keep adjusting fields until the result is satisfactory and then copy a matching request into the code base. That request comes from the Claude Console agent builder, which shows the equivalent API request as the agent is configured.